**Coordinate limits for the Ruby forecast tool**

A forecast request to the Ruby weather server from the Model Context Protocol (MCP) tutorial needs two numbers: `latitude` from -90 to 90 and `longitude` from -180 to 180. The Ruby MCP SDK rejects values outside those bounds before the tool's code runs. Clients see the tool as `get_forecast`, titled "Get Weather Forecast" and described as "Get weather forecast for a location." Its annotations, which are hints for hosts and carry no guarantee, come from the constant below via `annotations(**WEATHER_TOOL_ANNOTATIONS)`. The class holding all of this is `GetForecast`.

```ruby
WEATHER_TOOL_ANNOTATIONS = {
  read_only_hint: true,
  destructive_hint: false,
  idempotent_hint: true,
  open_world_hint: true
}.freeze
```